**MCP Inspector: the web backend**

The MCP Inspector (v2) is a developer tool for the Model Context Protocol that holds real credentials and starts real processes. Its web client is a browser app, and behind it sits a Node server that owns the MCP connections. That Node server can start stdio server processes when asked to. Because the backend can spawn processes, its API token is the barrier between that capability and anything else able to reach the port.